**I'm new to this and writing test inputs for my Claude prompt by hand is taking forever. Is there anything built in that can produce them?**

Yes, Anthropic added that to the Developer Console, its web interface for the Claude API, on July 9, 2024. The Console can automatically generate test cases for your prompts, and it uses Claude to write them. That means you don't have to author every case manually. The same release also brought an output comparison mode to the Developer Console, which shows the outputs from different prompts side by side, in case you are testing more than one version of your prompt.